**I'm pulling roles through `anthropic_beta_rbac_roles` in Anthropic's Terraform provider and need to remember one particular built-in role long term. My gut says matching on the name is fragile and I should keep the ID. Am I being paranoid?**

Your instinct is correct. In that data source, `display_name` is the name of the RBAC Role, and for a built-in role it is Anthropic's name for the access that the role grants. Anthropic may change this name. The provider's documentation therefore advises: "to keep a lasting reference to a role, store its `id`." Each entry in `items` carries both attributes, so you can read `display_name` to see what the role is currently called and save `id` as the value you refer to later.